**Q: I set `max_wait_seconds` to 300. Will the API cut the wait off after five minutes for me?**

It won't. On the Claude beta Messages API wait tool (`wait_20261101`), the optional `max_wait_seconds` field states the longest a single wait may last, measured in seconds, with allowed values from 1 up to 86400. The model is informed of that limit, but nothing on the server side enforces it. Ending the wait is your code's job.

```json
{"type": "wait_20261101", "name": "wait", "max_wait_seconds": 300}
```

With this declaration, your application should run a timer after each `wait` call and send the next request by the 300-second mark, or earlier if a result becomes ready or a `timeout_seconds` in the call's input runs out.